# Exercises: interpreting Compliance API records and errors

**Exercise 1.** The Compliance API was turned off in Claude Console for a week. The Activity Feed, its log of organization activity, still shows entries dated within that week. Name two kinds of entry that can legitimately appear.

*Answer.* One is the `org_compliance_api_settings_updated` activity for the disable itself, which is recorded although other activity isn't while the Compliance API is off. The other is Access Transparency events, which keep being recorded during an off period for organizations enrolled in Access Transparency.

**Exercise 2.** How can you learn who re-enabled the Compliance API in Claude Console?

*Answer.* Turning it back on produces the same `org_compliance_api_settings_updated` activity, which shows who made the change and when.

**Exercise 3.** A request to list chats fails with a 403. The error's `type` is `permission_error`, and its message reads:

```
Missing required scopes. Got: ['api:admin', 'read:compliance_activities'] Needed one of: ['read:compliance_user_data', 'read:org_audit']
```

What do the two lists mean?

*Answer.* The first list holds the scopes (permissions) on the calling key, and this is what a Console Admin API key reports when listing chats. The second holds the scopes that the endpoint would accept. The lists share no entry, so the call is refused.

**Exercise 4.** A Compliance Access Key was created with only `read:compliance_user_data`. Can it delete content?

*Answer.* No. Deletes need a Compliance Access Key created with `delete:compliance_user_data`, alongside the `read:compliance_user_data` scope used to access content endpoints.